**`confidence_reason` and `recorded` in the backflush check**

`confidence_reason` is the field that holds the supporting figures for the backflush check, which the `data-consolidate` skill of Claude for Manufacturing runs to see whether booked operation hours look posted from a standard. It carries which work orders were involved, their per-unit values, and the percentage apart. Rows of operation actuals that meet one of the check's tests are marked `probable_standard`, and every other row is marked `recorded`.